**An alternative to a user turn for instructions after a tool call**

*I've built a few agents on the Claude API and I know not to bury my directions in tool output. Is a user turn the only other place for guidance that comes up halfway through a conversation?*

There is a second route on models that support it: a mid-conversation system message, which is a system message sent partway through the conversation. It can carry developer instructions you might otherwise have placed in a `tool_result`, the block that returns tool output, where Claude may treat them as untrusted third-party content.

Confirm that your model supports this feature before relying on it. If it doesn't, put the instructions in a `user` turn after the `tool_result` block. With either placement, the tool result itself should contain only data.